**Q: Claude's ActiveCampaign connector has tools for working with lists, including making a new one and putting a contact on it, correct?**

Correct. The ActiveCampaign connector's listing in the Claude marketplace includes `create_list` and `add_contact_to_list`, which by their names match the two jobs you mention. They belong to a group of six list tools on that page:

- `list_lists`
- `get_list`
- `get_contact_list_memberships`
- `create_list`
- `update_list`
- `add_contact_to_list`

The listing shows the tool names without further detail on each one. They are part of a larger set that the listing puts at 390+ tools across campaigns, automations, contacts, deals, and reporting.